**Setup steps for the scheduled repository reviewer**

The Claude Cookbook scheduled repository reviewer, a Python Claude Agent SDK notebook, is set up in three steps. Install the two packages first:

```bash
pip install -U "claude-agent-sdk>=0.2.140" python-dotenv
```

Next, store your Anthropic API key in a `.env` file:

```
ANTHROPIC_API_KEY=your_key_here
```

Finally, load that file's variables into the environment:

```python
from dotenv import load_dotenv
_ = load_dotenv()
```

Python 3.11 or later is required, and the notebook should be run from its own directory so the files it writes land beside it.